A left sidebar listing chats and a main chat interface are the two React components in the `components/` folder of Anthropic's minimal Claude Agent SDK chat demo. The sidebar is `components/ChatList.tsx`, and the chat interface is `components/ChatWindow.tsx`. The WebSocket hook is kept in `hooks/useWebSocket.ts`, while the main app component is `App.tsx`. These frontend files are all under `client/` in Simple Chat App, part of the GitHub repository anthropics/claude-agent-sdk-demos.